**Reference: inputs and outputs of the hill-climb report builders**

Every flow in the claude-api skill's `/claude-api hillclimb` eval loop has a directory, `.claude/hillclimb/<flow>/`, that holds the record of its rounds. A report builder, run each round with `node` or `bun`, turns that directory into an HTML report.

**Selection.** Paths are relative to the skill's base directory.

| Condition | Builder |
|---|---|
| Full viewer is on disk | `shared/evals/report/build-report.mjs` |
| Full viewer is absent | `shared/evals/report/build-report-lite.mjs` |

**Inputs.** The builder consumes files that a round produces anyway:

- `summary.json`
- `results.jsonl`
- `traces/`
- `change.*`

Because these exist once the round is recorded, building the report requires no additional artifact.

**Outputs.**

| | Full viewer | Lite builder |
|---|---|---|
| Overview | Exec-summary table and trend charts | Summary table |
| Detail | Side-by-side transcript comparison | Per-case rows with the primary metric per round |
| Further content | Per-round diffs | Links to each trace file |
| `trajectory/scores.tsv` | Written | Written |

The full viewer places all of its content in one self-contained `report.html` inside the flow directory. A developer reading it sees what changed in a round and how transcripts differ on the page itself. A developer reading the lite report follows a case's primary metric across rounds and opens the linked trace files to read the transcripts. The scores file, `trajectory/scores.tsv`, is available in both setups.